**MSBuild from git bash for a Zoom Windows SDK project**

MSBuild, when launched from git bash on Windows, needs two adjustments according to the Zoom plugin's build-errors guide in Anthropic's knowledge-work-plugins repository. The path to `MSBuild.exe` is written in unix style with forward slashes, starting with `/c/`. Switches take a double slash, as in `//p:Configuration=Release //p:Platform=x64`, because git bash treats a single `/p` as a path.

```bash
"/c/Program Files (x86)/Microsoft Visual Studio/2022/BuildTools/MSBuild/Current/Bin/MSBuild.exe" \
  "C:\tempsdk\zoom-windows-sdk-sample\ZoomSDKSample.vcxproj" \
  //p:Configuration=Release //p:Platform=x64
```